**`scroll_amount`, `scroll_direction` and the two scrolling members**

`scroll_amount` is the optional distance input of `scroll` in the Claude API's browser use tool, `browser_toolset_20260801`. It counts scroll-wheel notches, ranges from 1 to 10, and is 3 when omitted. `scroll` also requires `scroll_direction` (`"up"`, `"down"`, `"left"` or `"right"`) and a `target: CoordinateTarget` marking the viewport position where scrolling happens. Its sibling `scroll_to` has neither a direction nor an amount: given `target: RefTarget`, a referenced element, it scrolls that element into view. The 1 to 10 range is stated to Claude but not enforced by the API, so your executor validates it.